A claude.ai chat can lose its session in the cloud and still exist. This can happen after a classic (chat-bundling) project is upgraded, which shifts most of the owner's sessions into the new project, and a Claude Enterprise organization then calls the Compliance API's Delete project. The chat's messages remain readable through Get chat messages, but the chat may reject new messages, and content held solely by the session may be lost. Removing the chat itself takes a call to Delete chat.